Gareth looked after the laptops of a small web agency, where everyone had installed Claude Code through npm alongside their other JavaScript tools. In late January 2026 the developers started forwarding him screenshots of a new notice about how the tool had been installed.

The notice came from Claude Code 2.1.15 (January 21, 2026), which added a deprecation notification for npm installations. A deprecation notification signals that users should move away from something, here the npm way of installing. It pointed users to one command:

```bash
claude install
```

For more installation options, it pointed to https://code.claude.com/docs/en/setup. Gareth replied to the team that the message concerned their npm installations and asked each person to run `claude install`.